Swapping a tool's implementation in the middle of an Anthropic Python SDK tool runner loop takes effect immediately: supply a function with the same name as an existing tool, and even a call already present in the message being handled executes the new function. A function tool becomes callable starting with the request that delivers its definition. Both behaviors belong to `runner.add_tools()`, which requires the runner to be created with `betas=["inline-tools-2026-09-15"]`, a beta.